**What one member-and-course record holds in Claude Academy**

For a given member and Claude Academy course, the Admin API holds at most one record. It says who enrolled (`actor`), which course it is (`course_id`, such as `acco_tk9do23ky8ac`, and `course_title`) and how far the member got (`status`). Three UTC time fields come with it: `created_at`, `updated_at` and `badge_issued_at`. The record has its own `id`, for example `acen_01JABCDEFGHXYZ`. You can recognize such a record by its `type`, which is `academy_enrollment`.